With the WeInc connector, a website can be edited by chatting with Claude. Supported changes include rewording a headline, updating hours, renaming a service, translating the site, adding a service, product or question, and adding a WhatsApp or Call button. Every change stores an undo point. Bigger design changes work differently: they open in the WeInc editor, where the user's request is ready to confirm.